Giving individual users their own `mcp_servers`, `skills`, structured data, or any provider, telemetry or policy key beyond the eight connection keys requires building an HTTPS service for the Claude Office add-in: the bootstrap endpoint, which is more effort but imposes no limits on shape. A single token, region or role is simpler to deliver. One `az rest PATCH` per user stores it as a flat string of 256 characters or fewer, and on Anthropic's Entra app only the eight connection keys can be carried this way. That lighter mechanism is extension attributes.